Getting Legacy zero data retention (Legacy ZDR) for an organization on the first-party Claude API (`api.anthropic.com`) starts with a request to Anthropic. ZDR is enabled per organization, so a new organization under the same account needs its own enablement. On the Claude API, the request goes to the Anthropic sales team through `claude.com/contact-sales`.